**A Cowork session starts without one of its folders**

When the app reports that a Cowork session began without a project folder, check how that folder is reached. The path may go through a link that points outside its containing folder, where the container is either another folder of the same project or one used by a Cowork task on your task list. Cowork doesn't mount a folder reached through such a symbolic link. Swapping it in the project for the real folder solves the problem.